**Structured outputs: sending the schema and reading the result**

Structured outputs make a Claude API response follow a JSON schema that you supply in `output_config.format`, with the type `json_schema`. This example asks for an object with a required `city` string and no additional properties:

```json
{
  "output_config": {
    "format": {
      "type": "json_schema",
      "schema": {
        "type": "object",
        "properties": { "city": { "type": "string" } },
        "required": ["city"],
        "additionalProperties": false
      }
    }
  }
}
```

Check `stop_reason` before parsing. With `end_turn`, the JSON is in the last `text` block of the response. Any other stop reason means that the JSON can be missing or incomplete.